# How to add the PagerDuty connector to Claude Tag

These steps give Claude Tag, the Claude that answers to `@Claude` in channels, access to PagerDuty incidents and on-call schedules. Have your PagerDuty API key ready.

1. Open **Organization settings > Claude Tag > Claude's connectors**.
2. Click **Add** and select **PagerDuty**.
3. In **Claude's API key**, enter the API key from PagerDuty.
4. Check **Allowed websites**. It comes preset to `api.pagerduty.com`. An account on PagerDuty's EU service region uses `api.eu.pagerduty.com` instead.
5. Look for a box that offers to include the PagerDuty plugin, which teaches Claude how to call the API. If the form shows it, leave it selected. If it doesn't, add the plugin on the **Skills and plugins** tab.
6. Stop before saving and think about reach. The first credential that you add for a service from the **Claude's connectors** tab is on in every workspace and channel the moment you save it. If PagerDuty should be available in fewer places, check where a new connector applies now, before the save.
7. Click **Connect** to save the connector.

To confirm the result, go to a channel where the connector is on, start a new thread, and send:

```text
@Claude what can you access from this channel?
```

Once the connector is live, PagerDuty is one of the entries in the list that Claude returns.